64k tokens is a sensible opening output limit for Claude Opus 4.7 at its two highest token-spending levels, `xhigh` and `max` effort. The figure is a starting point to tune from, not a fixed requirement. Its purpose is to leave the model space to think and to act while it works through tool calls and subagents. In a Messages API request, this limit is the `max_tokens` parameter, and the effort level is set separately in `output_config.effort`.